New Claude users at a consulting firm stare at an empty box, type a one-line question and leave unimpressed. The enablement manager needs a better first week.

Activation, the first phase of Claude enablement, takes every user to a first successful task with a connector, the component that gives Claude access to tools such as Slack or Google Drive. Its methods include:

- **A curated first session per role.** Share a one-pager or distribute a skill (task instructions for Claude) describing "your first 3 tasks" as, say, an analyst.
- **A side-by-side demo.** A champion, a power user who builds for the team, shows the same task as a short prompt with no connectors and as a delegated task with connectors.
- **1:many training.** Introduce skills, connectors, plugins and recurring tasks following the Introduction to Claude Cowork curriculum.

Users also need planned time to authenticate their connectors.